**Where a Zoom Video SDK Windows sample gets its token and session details**

Four values configure any of the Zoom Video SDK Windows samples: a JWT token, a session name, a password and a user name. They are supplied through the JSON keys `jwt`, `session_name`, `password` and `user_name`. The samples reference in the Zoom plugin for Claude shows them filled in like this, with a placeholder for the token:

```json
{
  "jwt": "your-jwt-token",
  "session_name": "test-session",
  "password": "",
  "user_name": "Bot"
}
```

The file that carries these settings for each sample is named `config.json`.